**Starting a case practice session in Claude**

A consulting case practice session with Claude begins with two inputs from the user. The first is an uploaded practice case study. The second is a statement of what the user is working toward, which might be interview prep, skill development, or learning proven frameworks. A prompt could open with "I'm practicing for consulting interviews" and then ask Claude to set up a practice scenario using the uploaded case.